The Quick Setup Tool, a downloadable file named `create-app.html`, is the recommended and fastest way to create a custom GitHub App for Claude Code Action. Opened in a web browser, it offers a "Create App for Personal Account" button, or for organizations, an organization name entry and a "Create App for Organization" button. The tool automatically configures all required permissions and submits the pre-configured app manifest.